An engineering manager is weighing whether to let a team try an automated language migration, and she asks for evidence of how such work gets checked. A colleague points her to `examples/run1-toml/audit-notes.md` in Anthropic's GitHub repository anthropics/code-migration-kit-with-claude-code. That file belongs to a folder of preserved run artifacts from the kit's first dogfood run, meaning the first time the kit was tried on a real migration. The run moved the Python library toml 0.10.2 (PyPI, MIT license, by uiri and contributors) to TypeScript; the library was analyzed and never vendored. The notes record "skeptic round 1", a review of the migration's inventory rows, each tied to a cited line of Python such as encoder.py:197. She should read the folder as a record of what happened, since its README states that the artifacts are not runnable demos. The receipts behind them are in the repository's `RUN-NOTES.md`.